**Self-Test: Reading the MCP Tunnel Compose File**

Try these questions about the reference Docker Compose file for MCP tunnels with programmatic access. The feature is a research preview on Claude Platform.

1. How many tunnel stack services are defined, and how many distinct images do they use?
2. What makes the `setup` service behave differently from `mcp-proxy`?
3. `cloudflared` runs `tunnel --no-autoupdate run --url http://localhost:8080`. Why does `localhost` reach a different container?
4. Which services carry restart, shutdown and log settings, and what are the values?
5. Name the five hardening measures.
6. Does using the file unchanged settle an organization's security requirements?

**Answers**

1. Three services run from two images. `setup` and `mcp-proxy` both use `us-docker.pkg.dev/anthropic-public-registry/images/mcp-proxy`, and `cloudflared` uses `cloudflare/cloudflared`. Both images are pinned by digest.
2. Its entrypoint is replaced with `/setup`, its command is `init --api-url=https://api.anthropic.com --output=dir:/data --token-version=1`, and it declares `profiles: ["setup"]`.
3. The line `network_mode: "service:mcp-proxy"` makes `cloudflared` share the proxy's network namespace. The service's one environment variable is `TUNNEL_TOKEN`.
4. `cloudflared` and `mcp-proxy` each contain:

```yaml
    restart: unless-stopped
    stop_grace_period: 30s
    logging:
      options:
        max-size: "10m"
        max-file: "3"
```

5. Images are pinned by SHA-256 digest, containers run as a non-root user, the filesystem is read-only, every Linux capability is dropped, and privilege escalation is disabled. In YAML the last four appear as `user: "65532:65532"`, `read_only: true`, `cap_drop` with `ALL`, and `no-new-privileges:true` under `security_opt`.
6. No. The file is one reference approach, and the operator is responsible for adapting it to the organization's own security requirements.